**Finding the best and worst model in Promptfoo results**

Identifying the top and bottom provider (tested model configuration) in output from the Promptfoo evaluation toolkit requires one number per provider across all prompts. The Claude Cookbook's July 2024 Retrieval Augmented Generation (RAG) guide gets it in Python by grouping a pandas DataFrame `df` of scores on provider and prompt. Any NaN cell is set to 0 before averaging, so it counts as zero. The final lookup applies `idxmax()` and `idxmin()` to the `Average` column.

```python
result = df.groupby(["provider", "prompt"])["score"].mean().unstack()
result = result.fillna(0)
result["Average"] = result.mean(axis=1)
result = result.sort_values(by="Average", ascending=False)
print(result["Average"].idxmax(), result["Average"].idxmin())
```